A company with a Google Cloud spend commitment may want to know whether its Claude usage helps meet it. However other Google Cloud Marketplace purchases count toward the commitment, the same treatment applies to Claude usage on the Anthropic-run offering. That offering is listed in Marketplace as **Claude Models on Google Cloud (Anthropic managed)**.